**While auditing a Claude API eval I noticed the seed isn't pinned. I was taught that reviewers comment and never touch the code. Do I just file a ticket?**

For something that small, go beyond flagging it: offer the fix and make it. In an eval audit, a finding that amounts to a small change is worth making directly. Pinning a seed is one example, and four others fall in the same class:

- adding a `status` field
- normalising before comparing
- randomising A/B
- re-drawing the split

Still describe what you observed and why it might matter, since the eval's author almost always has context you lack, such as a constraint or a deliberate trade-off.